The clock on Meera's OAuth 2.0 server drifts by some seconds, and a colleague suggests skipping time checks on incoming tokens to avoid false rejections. As the site reliability engineer, she wants a rule that tolerates drift without accepting stale tokens from Claude.

In a Claude Tag authorization server connection, Claude presents an identity token to her server in exchange for an access token. These identity tokens expire 10 minutes after they're issued. Her server should check the `exp` claim on each one, allowing up to 60 seconds of clock skew. A token that is 30 seconds past `exp` by her server's clock falls within the full allowance, while one that is two minutes past gets rejected.

Meera keeps the expiry check on and sets the skew tolerance to no more than 60 seconds in the standard JWT or OIDC library that also verifies the issuer, signing keys and audience.